**Does an advisor model ever earn its keep in a Claude app? I'm new to this and keep hearing mixed things.**

Yes, under one condition: the executor, the model doing the task, has to be genuinely weak. In a cost-reduction search for a Claude app, advisors pay off below the lead's tier, with a floor, so the benefit does not extend downward without limit. A genuinely weak executor is therefore a documented reason to run a task-shape preflight, the check that decides whether a multi-model design deserves testing. Outside exceptions like this one, a single strong model at the right effort level is the expected winner on cost and score.